A hobbyist is writing a Python helper that lets Claude check disk usage and list processes on a home media server. She searches the SDK for a class to import so that Claude can issue shell commands, and wonders what the minimal declaration is.

The Claude API's bash tool fits, and in Python it is declared as a plain object. Its `type` is `bash_20250124` and its `name` is `bash`:

```python
tools = [{"type": "bash_20250124", "name": "bash"}]
```

TypeScript, Ruby and cURL use the same plain object. Nothing else is needed in the declaration, since the tool is Anthropic-defined and its input schema is built into the model. Her script still does the execution: Claude sends a `tool_use` block, the script runs the command and replies with a `tool_result`.